Keeping a small data holder next to the code that calls Claude is convenient in Java, but check its modifier first. A nested class that serves as a structured outputs schema (the description of the JSON Claude should return) should be `static`. Moving it out to the top level is the other accepted choice.

```java
public class LeadImporter {
    static class ContactInfo {
        public String name;
        public String email;
        public String plan_interest;
        public boolean demo_requested;
    }
}
```

Either declaration suits a class handed to `outputConfig()`, the Claude Java SDK builder method that derives the JSON schema from it.